**Remote Control errors out behind our proxy since the update. What changed, and where are the debug logs?**

Claude Code 2.1.326 changed how Remote Control connects through a proxy. Its requests now use a CONNECT tunnel, so a proxy that refuses CONNECT stops Remote Control with an error. Whether your proxy permits CONNECT is the first thing to check. The same release moved the logs as well: the session debug logs that Remote Control writes under `--verbose` now go to `~/.claude/child-logs/`. Look in that directory when you run with `--verbose` to investigate the failure.